The MCP Infrastructure Working Group works on the shared infrastructure of the Model Context Protocol project itself. Infrastructure for individuals, companies or third-party MCP deployments is out of its scope. The group also does not cover protocol and SDK design, release decisions, website content or the roadmaps of other groups.